**Q: Why does my Claude Fable 5.2 migration agent chat at first, then plow through file after file in silence? It looks frozen to the user.**

Long chains of tool calls reduce how often Claude Fable 5.2 writes progress updates, the brief notes that introduce a tool call. An agent making many calls in a row can therefore go quiet while it keeps working. Each tool call has at most 1 update before it, and Claude can skip any of them. Higher effort also lowers the count.

Two remedies exist: ask for updates in the system prompt, or count silent tool-calling steps and send a turn-scoped system message requesting one. Progress updates are in beta on the Claude API. To see their text apart from reasoning, use `display: "updates"` with the `thinking-display-updates-2026-08-18` beta, because the default `"omitted"` returns empty blocks.